**Q: What does `disableSideloadFlags` actually block in Claude Code? Just `--plugin-dir`?**

More than that. The setting rejects `--plugin-dir` and `--plugin-url` at startup, and it keeps mods that Claude writes during a session from loading. A mod is a plugin that runs code inside Claude Code. It also rejects `--agents` and `--mcp-config`, so check whether your users rely on those flags before setting it to `true` in managed settings.

Once it's deployed, `claude --plugin-dir ./any-mod` exits with a message that starts:

```text
--plugin-dir is disabled by your organization's managed settings (disableSideloadFlags)
```

Users can still load mods in plugins synced from claude.ai, and in skills-directory plugins unless your marketplace allowlist leaves out `skills-dir`.